The job-post-builder offer letter template in Anthropic's Small Business plugin flags three of its default clauses as US terms: at-will employment, FLSA exempt status and 401(k). Its legal reminder says that outside the US these are "placeholders for the equivalent local terms, not defaults." An employer in another country is therefore meant to treat each clause as a spot to fill with the local counterpart, and the template also requires review by qualified legal counsel before use.